`LINEAR_ALLOWED_ORG_IDS` is a setting of the bridge in the Linear × Claude Managed Agents quickstart (anthropics/claude-quickstarts). It takes a comma-separated list of Linear organization IDs. Setting it pins the choice of which workspace the bridge serves, or lets the bridge serve more than one workspace. The server logs the organization ID on each install. To hand the bridge to a different workspace, delete `.linear-tokens.json` and install again.